**Putting agent definitions under review**

A team running an internal data-cleanup tool keeps a Python script called "bootstrap" that one person runs by hand whenever the agent's prompt changes. Nobody can say from the repository what configuration is live.

For Managed Agents on Claude Platform, the recommended approach is to define agents and environments as version-controlled files and sync them with the `ant apply` CLI command. This divides the work in two. The CLI owns the control plane, meaning the creation and updating of agents and environments. Application code owns the data plane, meaning the sessions that it starts with the stored agent ID, such as `client.beta.sessions.create` in the Python SDK.

Creating these objects in code, through `client.beta.agents.create` or `client.beta.environments.create`, remains available for when provisioning must be programmatic. Even then, production code keeps the agent create call in setup and out of the request path.